The Claude Cowork product guide from Anthropic lists six key capabilities in its product overview. They are local file access, sub-agents, real deliverables, long-running work, scheduled tasks and Projects. In that order, they cover reading and writing files directly, running pieces of a task in parallel, producing files ready to hand off, working as long as a task takes, running saved tasks on demand or on a cadence, and grouping related tasks in a workspace.